A graduate student is at her parents' house with a laptop, while her Claude Code session runs on a lab computer across town. She needs to authorize a claude.ai connector again over SSH, and a sign-in window opening on the lab monitor would be useless because nobody is sitting there.

The `--no-browser` flag of `claude mcp login` handles this. It keeps the command from opening a browser on the machine where it runs. That matters with Remote Control, the Claude Code feature for driving a local session from claude.ai/code or the Claude mobile app, since the session's machine might not be the device in your hands. She runs this on the lab computer:

```bash
claude mcp login "claude.ai Slack" --no-browser
```

It prints a claude.ai link and exits, and she opens the link in her laptop's browser to finish authorizing.